Syncing plugin marketplaces is the purpose of the self-managed GitLab configuration that an organization admin can create. The Claude Compliance API notes the creation in its activity list, `GET /v1/compliance/activities`. The entry always includes the configuration's ID in `gitlab_configuration_id`, and it may include the GitLab instance's `hostname`, a `port` and a `display_name`. Look for the `GitlabConfigurationCreated` object, whose type value is `gitlab_configuration_created`.